**Choosing a Skill or Agent in Adspirer Social Ads**

The Adspirer Social Ads plugin for Claude, which handles Meta (Facebook and Instagram) and TikTok advertising, contains six skills: `adspirer-paid-social`, `adspirer-social-ad-creative`, `adspirer-social-ads-optimization`, `adspirer-social-ads-performance`, `adspirer-social-ads-tools` and `adspirer-social-campaign-launch`. It also includes one agent. The questions below match common jobs to the component that Adspirer's listing describes for them.

**Is the job strategy, campaign planning, or a task that spans reporting, creative and optimization?** That is the scope of `adspirer-paid-social`, which plans and coordinates Meta and TikTok advertising through Adspirer.

**Do the ads themselves need writing or refreshing?** Use `adspirer-social-ad-creative`. It handles ad copy, creative concepts, fatigue analysis and proposed tests, based on brand and performance evidence.

**Is money being wasted, or is the budget pacing poorly?** `adspirer-social-ads-optimization` locates wasted spend on both platforms and improves pacing. It is meant for optimization recommendations and for changes the user approves.

**Is a new campaign being built?** `adspirer-social-campaign-launch` plans and creates Meta and TikTok campaigns. Its builds involve approved budgets, targeting, creative, paused creation and readback.

**Does the work have several steps?** Multi-step paid-social work is what `adspirer-social-advertising-agent` is for. The agent draws on the Adspirer Social Ads skills to coordinate campaign analysis, creative research, planning and approved paused builds across Meta and TikTok.